For the Claude Security Plugin's GitHub Action, Amazon Bedrock and Foundry match full OIDC subjects. A full subject is the repository's subject, written `<subject>`, with a suffix for the kind of run. Pull request reviews use the first pattern below. Scheduled and manual scans use the second, with one entry for each branch that gets scanned.

```text
<subject>:pull_request
<subject>:ref:refs/heads/<branch>
```